**Four Mistaken Beliefs About Upgrading the `anthropic` Python SDK to 1.x**

**"A clean type-check run before the upgrade shows that the code is ready."** Order matters here. Tools such as `pyright` and `mypy` flag the edits that 1.x requires once 1.x is installed, so install first and check afterwards.

**"A clean run after the upgrade proves the job is finished."** The type checker reports nearly all of the needed changes, which are almost entirely mechanical, but nearly all is short of all. Treat its output as a cross-check against your own inventory of call sites, and keep both.

**"Any upgrade guide is as good as another."** One document is authoritative for the 0.x to 1.x changes: `MIGRATION.md` in the `anthropic` Python SDK repository. If a secondary guide contradicts it, follow `MIGRATION.md` and mention the conflict when you report on the upgrade.

**"A lower bound is enough to stay on 1.x."** A requirement of `>=1` alone is also satisfied by 2.x, and the two lines differ in the API version they send to the Claude API:

| SDK line | API version sent |
|---|---|
| 1.x | `2023-06-01` |
| 2.x | `2026-10-21` |

A project that means to remain on 1.x, and so to keep sending `2023-06-01`, sets both bounds. In a `requirements.txt` file the line reads:

```text
anthropic>=1,<2
```

Going to 2.x and API version `2026-10-21` is a different migration, to be planned as its own piece of work.